A junior associate inherits a regulatory investigation midway. He opens the case folder that his predecessor kept with Claude and needs to know which file tells him the basics, which tells him what happened when, and where his own jottings belong.

In Anthropic's `litigation-legal` plugin, each matter folder under `matters/` follows the same layout. `matter.md` records the client, counterparty, matter type, key facts and overrides, the last being matter-specific departures from the practice playbook. `history.md` is a dated log of events, decisions, drafts and reviews. `notes.md` is for free-form working notes. A subfolder named `outputs/` holds skill outputs for the matter, and it is optional, so he may not find one.

He can read `matter.md` to learn who the parties are, go through `history.md` for the sequence of events, and use `notes.md` for his loose thoughts.